**Q: I'm working through the Research Desk sample in Anthropic's cwc-workshops repo. How does it judge whether a filing analyst agent did a good job?**

The Research Desk, workshop sample code in the GitHub repository anthropics/cwc-workshops, builds an equity research desk on Claude Managed Agents and dispatches one filing analyst agent per ticker. Each analyst is graded by an outcome rubric stored in `research-desk/prompts/analyze_rubric.md` and titled "Rubric: filing analysis for {ticker}". The rubric has five criteria:

1. Scorecard delivered
2. Numbers are grounded
3. Risk work is comparative
4. Memory note written
5. Honest uncertainty

Its opening instruction reads "Grade each criterion independently against the deliverables", so each of the five is assessed on its own.